A tech lead at a small payments startup keeps hearing that her team can ship fast or ship carefully, but not both. Her best reviewer carries the team's quality rules in his head, and every release waits on him.

Boris Cherny, creator of Claude Code at Anthropic, addressed this trade-off in an "Office Hours with Boris Cherny" conversation with Spotify's Niklas Gustavsson. He said that setting reliability and quality against speed feels to him like a false dichotomy. His reasoning was that a team wanting to go faster needs to automate its quality practices so that they are better encoded.

He named the places where those practices can live: a skill, a CLAUDE.md file, or some set of instructions, each being something Claude can carry out. Following that view, the tech lead would write her reviewer's rules down in one of those forms.